**Regions where Claude Code fast mode works on Agent Platform**

Three locations allow Claude Code fast mode (lower latency at a higher per-token cost) on Google Cloud's Agent Platform: global, the US multi-region and the EU multi-region. Opus 5.6 or Fable 5.2 has to run in one of them. Outside those locations, a non-interactive session gets standard speed, while a user who types `/fast` sees text that includes `Fast mode needs Vertex region`.